The `system_and_tools_changed` pattern, with kind `multiple`, is reported when a Claude API request re-renders both the system prompt and the tools while leaving `messages` as they were. Replayed `thinking` blocks then fail the preserved-thinking prefix check, which tests for an unchanged prior conversation. A connector landing on the second request can cause it, and so can a restart or resume that derives both values again. The fix is to replay the stored prompt and tool text across restarts and across model switches.